**Q: I'm moving from the Claude Messages API to Managed Agents. Can I carry over my web search setup as is, including `max_uses`?**

Not entirely. In Managed Agents, web search belongs to the agent toolset, and it is switched on by default as soon as you add that toolset.

Two kinds of settings carry over: domain lists and `user_location`. Put them on the toolset's `web_search` entry.

Three options are unavailable for web search in Managed Agents: `max_uses`, `citations` and `cache_control`. If your Messages API configuration caps searches with `max_uses` on the `web_search` tool, that setting can't be moved over, so leave it out of the Managed Agents configuration.